**Is there an audit event when someone's permission to run Smart Reports on certain teams changes?**

Yes. The Claude Compliance API activity feed (`GET /v1/compliance/activities`) records it as `claude_insights_resource_access_updated`. A Smart Report is an aggregate analysis of an organization's usage, and a member's delegated scope is the set of directory groups, or values of one directory attribute, that the member may run those reports on.

The activity appears when an organization admin sets or revokes that scope, and also when Smart Reports itself, as a system actor, revokes it because the member left the organization. The required `account_id` field, for example "user_01HX...", identifies the member whose scope changed.

```
GET /v1/compliance/activities?activity_types[]=claude_insights_resource_access_updated
```